**How Claude Security decides what matters**

A scanner that reads only code cannot see every control that protects that code once it is running. Anthropic's Claude Security, in the version announced on October 21, 2026, addresses this gap with two project-level inputs, and it uses them to shape what it reports.

The first input is the *knowledge base*. Every project has one, and the team writes it. It is the place to explain how the code is deployed, which security policies apply, and whatever else a security engineer joining the team would need to know. Context of this kind helps Claude Security pass over risks that the environment already handles.

The second input is the *threat model*. Claude Security generates it from the project's code, and the team can then review it and edit it. Later scans rely on these threat models when deciding what is worth flagging.

The threat model also reaches into each *finding*, which is a single issue that a scan reports. A finding carries a severity rating, and that rating is judged against the project's threat model. A finding also explains how an attacker could reach the vulnerable code, and it can include a diagram of the attack path. Anthropic's stated purpose for the rating and the explanation is prioritization: teams can fix first what is actually reachable.